Noor gave Claude two custom tools in Claude Code: one renders a chart, and one wipes a test database. She had been cramming "harmless" and "dangerous" into their descriptions, and she wanted the chart to reach Claude as a picture.

Claude Code 2.1.333 (November 30, 2026) added traits for tools that a mod (plugin code using the `$` API) registers with `$.tool.register`. The traits are read-only, concurrency-safe, destructive, runs code, a search hint, a when-to-use line and a display title. Noor marks the chart tool read-only and the wipe tool destructive.

The release also added two fields to a mod's `tool.run` answer. `content` gives Claude text and image blocks for the tool call, so the chart can go back as an image block. `isEnd` ends the turn after the call.